**We run sign-ups on our own site, and I'd love to push those people into a Zoom webinar and later pull the list of who's signed up. Which calls handle that?**

Both jobs use the registrants path in the Zoom REST API. The webinars reference in the partner-built Zoom plugin (anthropics/knowledge-work-plugins repository) shows these two endpoints:

```bash
POST /webinars/{webinarId}/registrants
GET /webinars/{webinarId}/registrants
```

The `POST` call adds a registrant to the webinar, and the `GET` call lists the webinar's registrants. In each case `{webinarId}` identifies the webinar, and the HTTP method decides whether you are adding or listing.